The agreement between Anthropic and a university governs the use of a Claude for Education plan account. Anyone whose account comes from that university's Claude for Education partnership uses it under this agreement. For details of what the agreement says, a user should contact their Claude for Education administrator.